Every `skills` entry on a Claude Managed Agents (beta) agent has a `type` and a `skill_id`. For a skill from Anthropic the type is `"anthropic"`, and for a custom skill it is `"custom"`. A CreateAgent body can include both kinds:

```json
"skills": [
  { "type": "anthropic", "skill_id": "xlsx" },
  { "type": "custom", "skill_id": "skill_abc123", "version": "1" }
]
```

The `version` on the custom entry is written as the string `"1"`, in quotation marks. The array holds up to 500 entries.